**How often does the inbox skill at Anthropic's BD team run, and what does it do?**

It runs every hour. On each run, the inbox skill used by Anthropic's business development team scans a rep's inbox, identifies every thread the rep needs to answer, and drafts a reply. The rep then reads the draft, edits it, and sends it. John Albert, the Anthropic business development rep who described the skill in an article dated August 7, 2026, calls it the heaviest workflow built on the team's sales knowledge base, the document of commonly received sales questions and the team's best answers to them.